**Won't a smarter model just ignore my old nagging instructions?**

*Years of "verify twice" and "be maximally thorough" are sprinkled through our prompt because an older Claude model cut corners. A newer one will shrug those off, surely?*

The opposite happens. A newer Claude model follows such compensating instructions to the letter, so it runs extra tool rounds and writes extra text. You pay for both, and accuracy doesn't improve.

Anthropic measured this on a support-desk evaluation with Claude Opus 5. Deleting "verify twice" lowered the cost per ticket, and deleting "be maximally thorough" lowered it almost as much. Lines like these are good candidates for removal when you audit the prompt against the model you run today.